**I already define my workspace as an `anthropic_workspace` resource. When adding a service account to it, I can reference that resource instead of pasting the workspace ID, can't I?**

Yes, and the documented example for `anthropic_workspace_service_account` in the Anthropic Terraform provider (public beta) does exactly that:

```terraform
resource "anthropic_workspace_service_account" "example_workspace_service_account" {
  workspace_id       = anthropic_workspace.example_workspace.id
  service_account_id = "svac_01SDCCSbTxrXDpWc1phhtcfK"
  workspace_role     = "workspace_admin"
}
```

Here `workspace_id` takes its value from another resource through `anthropic_workspace.example_workspace.id`. The `service_account_id` is a literal string, a sample ID beginning with `svac_`, and `workspace_role` is set to "workspace_admin", which gives the service account that role in the workspace. Substitute your own workspace reference, service account ID and role.